A board-game café keeps its AWS region in a config value and uses Claude through Amazon Bedrock's `bedrock-mantle` to explain rules to customers. Its PHP developer guesses at argument names for handing that value to the client and isn't sure that any guess is correct.

The Anthropic PHP SDK names the argument `awsRegion`. The client for `bedrock-mantle` is `Anthropic\Bedrock\MantleClient`, which is created with `new`, and the region goes in as a named constructor argument:

```php
use Anthropic\Bedrock\MantleClient;

$client = new MantleClient(awsRegion: $region);
```

Here `$region` holds the café's configured AWS region. This form is specific to the `bedrock-mantle` client. The `bedrock-runtime` client, `Anthropic\Bedrock\Client`, is created differently, through the static constructors `::fromEnvironment()` or `::withCredentials()`.